**Q: What guidance does Anthropic's Slack GIF skill give on picking colors, and on drawing harder things like hearts or snowflakes?**

On color, the slack-gif-creator skill (in the anthropics/skills GitHub repository) advises vibrant, complementary colors and attention to the overall composition. It also asks for contrast, which it spells out as dark outlines on light shapes and light outlines on dark shapes.

Complex shapes such as hearts and snowflakes get three pieces of advice. Build them from combinations of polygons and ellipses, calculate the points carefully so that the shape is symmetrical, and add details. As examples of detail, the skill mentions a highlight curve on a heart and the intricate branches of a snowflake.